**`tool_runner()` on the March 30 scheduling prompt**

`client.beta.messages.tool_runner()`, the Anthropic Python SDK's beta tool runner, can be measured against a hand-written loop using one example calendar agent on `claude-opus-5-6`. Both versions receive the prompt "Check what I have on Monday, March 30, 2026, then schedule a one-hour planning session that day that avoids any conflicts." The expected output is identical: the 2pm to 3pm meeting is found and the session lands at 10am to 11am. The runner version has roughly half the lines and contains no manual loop.